Private keys in a Claude Enterprise MCP tunnel, whether the key of your certificate authority (CA) or the key of your proxy's server certificate, can be used to impersonate the proxy when combined with a connect token. An attacker with that token and either key can run a proxy that Anthropic trusts and read your requests, including OAuth tokens. The tunnel's TLS session from Anthropic to the proxy offers no defense against this.